**Which Claude plugin has `pixel-attribution` and `get-shop-info`?**

Ten tools make up the set that includes `pixel-attribution` and `get-shop-info`. Two of the others have SQL in their names, `run-sql` and `find-sql-examples`, and two mention tables, `get-available-tables` and `get-table-schemas`. The remaining four are `explain-metric-change`, `get-date-range`, `get-summary-kpis` and `search-knowledge-base`. All ten belong to the Triple Whale plugin for Claude, as shown in its listing on claude.com.